**SSH in chats**

**SSH in chats**, found in **Organization settings > Capabilities** if your Team or Enterprise organization has it, is the setting to turn off to block SSH in chats and Cowork tasks. Once Claude Science is set up, the same setting also appears as **SSH** in **Organization settings > Claude Science**. Turning off **Computer access**, for the organization or a role, isn't enough to block SSH in the Claude desktop app. Claude Code's desktop sessions need their own step: turn SSH sessions off in managed settings.